**Matching credentials to a host when archiving a Claude environment**

The credentials in Anthropic's archive examples depend on where the request goes. AWS keys with SigV4 signing go with `aws-external-anthropic.$AWS_REGION.api.aws` on Claude Platform on AWS, where a header named `anthropic-workspace-id` carries the workspace. A gcloud application-default access token goes with `claude.googleapis.com` on Google Cloud (Anthropic managed), where the workspace and project are written into the URL instead. An Anthropic API key, sent as a Bearer token, goes with api.anthropic.com. All three reach the same beta operation, Archive Environment, which archives an environment by ID.